Two advisors have just left a large firm to open their own shop. Nobody configures systems for them anymore, and they are wary of tools that take long assembly before they do anything useful.

Anthropic positions Claude for Financial Advisors, a plugin installed in Claude, for how Registered Investment Advisors (RIAs) run. It says Claude comes configured for an independent practice, and that the connectors, workflows and approval steps a firm needs are ready on day one, with a guided path to help every advisor use it. Connectors are the links to a firm's custodian, portfolio, planning and CRM systems.

On oversight, Anthropic says workflow activity can be documented to support the firm's recordkeeping and oversight. It recommends the Enterprise plan for RIAs, and that plan includes audit logs.